**Q: I went looking for `rfq_issued_at` in the field tables of claude-for-manufacturing's supplier-caused flag contract and couldn't find it anywhere. Was it forgotten?**

It was left off deliberately. The stamp, which marks when the request for quotation went out, belongs to the `supplier-quote-request` skill. That skill consumes the flag, and it cannot write back into a payload it received without reversing the direction of flow that the contract is built on. It records `rfq_issued_at` in its own sourcing record instead. The flag therefore carries only the two stamps that exist when it is emitted, `escape_detected_at` and `determination_made_at`. The contract says this is the only arrangement in which each stamp is written by the skill that actually owns the event.